At a research nonprofit, Claude can crunch an attached spreadsheet in Chat in Claude Desktop on third-party (3P), but its code can't find the files in the project's folders. The administrator recently tightened some tool rules.

Those rules may explain it. The advanced file analysis sandbox, where Chat runs code, normally sees project folders read-only in a conversation inside a project. It doesn't see them in a conversation that starts while a rule for `"Read"`, `"Grep"`, or `"Glob"` is set in any of these places:

- `disabledBuiltinTools`
- `builtinToolPolicy`, with a value other than `"allow"`
- Claude Code's own managed settings on the device, as a deny or ask rule

The administrator checks all three. Because the condition applies when a conversation starts, users should begin a new conversation after the rule is removed.